Drive, export, and job status all appear in the tool names of one media plugin for Claude. The pair with "drive" in the name is `picsart_media_drive_list` and `picsart_media_drive_save`, and the other two are `picsart_media_export` and `picsart_media_job_status`. All four are among the tools shown on the Claude marketplace listing for Picsart Media Studio, which works with Picsart Drive files.